A freelance bookkeeper who pays for a Claude subscription avoids test versions of software in her daily work. Having heard that Claude could work inside her browser, she wanted to know whether that feature was still a trial, and whether her particular subscription included it.

The feature is Claude in Chrome, in which Claude works from a side panel in the browser. Anthropic announced in its changelog that the feature had left beta, the test stage of a product, and become generally available. The announcement put it this way: "Claude in Chrome is now out of beta and available on every paid plan."

Both of her questions have an answer there. The product is no longer a beta, and because availability covers all paid Claude plans, the plan she pays for is one of them.